**Names of the helpers for registering MCP tools on a worker, per language?**

A self-hosted sandbox worker in Claude Managed Agents (beta) needs two helpers. One converts MCP (Model Context Protocol) tools into tools the worker can run, and the other supplies the built-in toolset. Register both outputs together.

| SDK | Converts MCP tools | Built-in toolset |
| --- | --- | --- |
| Python | `async_mcp_tool()` | `beta_agent_toolset_20260401()` |
| TypeScript | `mcpTools()` | `betaAgentToolset20260401()` |
| Go | `mcp.NewBetaTools()` | `agenttoolset.BetaAgentToolset20260401()` |

In Python, where `listed` is the result of `list_tools()` on your open `mcp_session`, the conversion is `mcp_tools = [async_mcp_tool(tool, mcp_session) for tool in listed.tools]`. The `tools` argument of `EnvironmentWorker` then combines the two: `lambda env: [*beta_agent_toolset_20260401(env), *mcp_tools]`.